Before each instruction to her refactoring agent, Mei copies the whole project folder so she can recover if an edit goes badly. The backups pile up. The Claude Agent SDK for Python covers this with file checkpointing and a method on `ClaudeSDKClient`, its class for multi-turn sessions.

`rewind_files(user_message_id)` is async and puts files back into the state they were in at the user message she names. It has one prerequisite: `enable_file_checkpointing=True` must be set. With that on, Mei passes the ID of the message she wants to return to:

```python
from claude_agent_sdk import ClaudeSDKClient


async def undo(client: ClaudeSDKClient, user_message_id: str):
    # requires enable_file_checkpointing=True
    await client.rewind_files(user_message_id)
```

A session created with `fork_session()` lacks the original's checkpoints, so it can't be rewound to one captured before the fork.